Committing a Plugins API credential to a repository or passing it around is warned against: the credential belongs to the Claude Enterprise organization and stays valid even once its creator has left. That credential is an Enterprise Admin API key. The organization's primary owner generates it in claude.ai by opening **Organization settings** and choosing **API**, which leads to the API settings page at https://claude.ai/admin-settings/api-access.